**Design Note: Choosing Examples for Our Athlete Meal Plan Prompt**

**Background.** Our application sends Claude, through the Claude API, a prompt that produces meal plans for athletes. We already run prompt evaluations, and the report lists each test case with its criteria, Claude's output and a score.

**Decision.** We will add sample input/output pairs to the prompt to guide Claude's responses. This technique is known as "one-shot" or "multi-shot" prompting, and it ranks among the most effective prompt engineering techniques.

**Where the examples come from.** The evaluation report is our supply of candidates. We look for the highest-scoring outputs and reuse each one together with the input that produced it. Given a row scored 10 and a row scored 8, the row scored 10 is the candidate. If a run contains no 10, we take the highest score available. These pairs help Claude understand what "perfect" output looks like for our particular use case, which is meal planning for athletes.

**Selection rules.** Two rules narrow the candidates:

1. *Address the most common failure cases.* We identify the ways in which the prompt's outputs most often fall short, and we include examples that handle those situations well. If plans frequently miss an athlete's restrictions, for instance, we want an example in which the restrictions are respected.
2. *Stay relevant to the task.* Every example must be a meal plan request with a meal plan response. A well-written pair from an unrelated task does not qualify.

**Result.** Each example in the prompt is a top-scoring pair from our own evaluations, concerns athlete meal plans, and is chosen with our most frequent failures in mind.